A dog-grooming business set up an AI assistant with a single line of instruction: "Answer customer messages." Tomás, who owns the place, finds the replies inconsistent. Some run long, some sound stiff, and some wander into topics he never wanted covered.

Description, one of the four dimensions of the 4D Framework in Claude Academy's AI Fluency for Small Businesses course, addresses this. The course teaches guiding an AI-powered workflow with clear Product, Process and Performance Descriptions. A rich Description defines three things: what the system produces, the step-by-step logic it follows, and its tone, boundaries and behavior rules. Tomás could specify a short reply as the output, list the steps from identifying the question to answering from his service list, and set a friendly tone with a rule that complaints pass to him.